A contributor who wants instructions for writing a Model Context Protocol (MCP) proposal, or SEP, is served by `docs/community/sep-guidelines.mdx`. Someone who needs a short reference on formatting, naming, sponsor responsibilities or acceptance criteria turns to `seps/README.md`. The two must stay synchronized with each other and must describe the PR-based workflow, a requirement set by SEP-1850 when it was accepted on 2025-11-28.